**Decision guide: choosing a matcher for a Claude Code hook**

In a Claude Code plugin, hooks are defined in `hooks/hooks.json`. Under each event, such as PreToolUse, Stop, or SessionStart, every entry pairs a `matcher` with a `hooks` array. The matcher decides which tools trigger the entry by comparing against tool names. The hook-development skill in Anthropic's plugin-dev toolkit describes four matcher styles and several common patterns, arranged here by need.

| If the hook should cover... | Use this matcher | Style |
|---|---|---|
| One named tool | `"Write"` | Exact match |
| Bash commands only | `"Bash"` | Exact match |
| All file operations | `"Read\|Write\|Edit"` | Multiple tools |
| Every tool | `"*"` | Wildcard |
| All MCP tools | `"mcp__.*"` | Regex |
| One plugin's MCP tools | `"mcp__plugin_asana_.*"` | Regex |
| All MCP delete tools | `"mcp__.*__delete.*"` | Regex |

MCP stands for Model Context Protocol. In the multiple-tool style the names are separated by plain pipes, as in this entry for writes and edits:

```json
{
  "matcher": "Write|Edit",
  "hooks": [
    {
      "type": "prompt",
      "prompt": "Validate file write safety"
    }
  ]
}
```

Two conditions apply whichever style is chosen. Matchers are case-sensitive, so `"Bash"` and `"bash"` are different strings. In addition, a plugin's hooks do not replace the user's: they merge with the user's hooks and run in parallel, which means a tool call can match entries from both places.